Claude Data, the feature that builds dashboards and other formats from connected company data, gives better results when a request says what the user wants to know, not just what to chart. "How do this month's signups by channel compare with last month's?" gets further than "a signups chart." If the data lives in a specific table or app, the request should name it.